**A live chat with the odd tricky question**

Guests at a hotel group use a chat window to ask about breakfast hours, parking and late checkout. They expect a reply while they are still looking at the screen. Now and then someone asks something harder, such as rearranging a three-room booking across changed dates. Arjun, the developer, is considering a slower model for everything just to cover those rare cases.

Claude Haiku is ideal for user-facing applications that need real-time interactions, and it can keep extended thinking in reserve for the occasional harder task. Extended thinking lets Claude Haiku 4.5 think through harder problems once it is enabled with a token budget.

Arjun can run the chat on Claude Haiku 4.5 and enable extended thinking for the booking puzzles. He must make that call himself, because Haiku won't decide on its own how much reasoning a request needs.